All 12 plugins in Anthropic's claude-for-legal repository share one record of who the company is, so editing its name, industry, jurisdictions, practice setting or stage reaches beyond litigation work. Such edits flow through `~/.claude/plugins/config/claude-for-legal/company-profile.md`, and the user is warned that the change affects all 12 plugins. Writing to that shared file and giving that note is a step in `/litigation-legal:customize`, the profile-editing skill of the litigation-legal plugin.